To quote a Zoho Desk complaint word for word, Claude runs `getThreads` on tickets with complaint-like subjects, after listing tickets through `getTickets` sorted by `recentThread` and with `receivedInDays` at 30 or 90, whichever matches the window. Extra ticket fields come through `fields`, because `getTickets` will not accept `include`. Header counts of open, overdue and on-hold tickets come from `getTicketsMetrics`. This sequence is laid out in the review-reputation skill of Anthropic's Small Business plugin.